Claude Sonnet 5.6 follows the same append-only conversation rule as Claude Opus 5.6 in the Messages API. On both models, the `system` prompt, `tools`, and messages that precede a returned thinking block have to stay as they were, and a changed prefix returns a 400 error by default. Code coming from Claude Sonnet 5.6 therefore already lives with this rule. The model switch itself grants no exception: a conversation that moves from Claude Sonnet 5.6 to Claude Opus 5.6 must keep its earlier turns unchanged.